**My error handler for removing service accounts from workspaces only looks at HTTP status. Is there a more specific code to check?**

Yes, read `error.details.error_code` in the response body. The Claude API's Delete Service Account Workspace Member endpoint (`DELETE /v1/organizations/workspaces/{workspace_id}/service_accounts/{service_account_id}`) lists one specific code there: `sandbox_egress_restricted`, which comes with HTTP status 403. When you receive a 403, comparing `error.details.error_code` against `sandbox_egress_restricted` tells you whether you hit that case.

Your handler still needs its status-based branches. Like any method, this endpoint can also return the API's general HTTP errors, and it returns 400 when the target workspace is archived. An already removed membership is not an error, since removal is idempotent and returns 200.